# Decision guide: long-running and interrupted work in Claude Code

Claude Code 2.1.319, released November 6, 2026, adjusted several features for work that outlasts a single step. Use the questions below to decide whether you need to act.

**Should a self-paced `/loop` survive a turn that doesn't reschedule it?**
The release made such a loop end at that point; earlier it scheduled a fallback wakeup. Leave the default if ending is what you want. For the earlier behavior, set:

```bash
export CLAUDE_CODE_LOOP_KEEPALIVE=1
```

**Do you want MCP tasks in the terminal?**
When an MCP server runs a tool call as a task, Claude Code sends it to the background and reports the result to Claude on completion. As of 2.1.319 this no longer depended on feature-flag fetching, so it worked on Bedrock, Vertex, Foundry and LLM gateways, and with `DISABLE_TELEMETRY`. If you don't want MCP tasks, set `CLAUDE_CODE_DISABLE_MCP_TASKS=1`.

**Does a PostToolUse hook of yours take long?**
PostToolUse hooks run after tool calls. The release extended them to tool calls that finish after a new message has interrupted the turn, and in that case gave them up to 10 seconds. Check that the hook's work fits in that window.

**Will Monitor's WebSocket watch run unattended?**
Look for a permission rule that covers every Bash command, because the watch was changed to obey it. If the rule is a deny, the watch is refused. If it is an ask, expect a prompt: auto mode, bypass mode and an allow on Monitor all lost the ability to skip it.